**Our default branch already has a ruleset. Is that enough for PR Steward, or do release branches need something too?**

The default branch rule doesn't finish the job if you care about other branches. PR Steward pushes commits to pull requests, and any additional branch you want shielded from those pushes needs GitHub rules of its own. So if you keep release branches that PR Steward shouldn't alter, add rules to them.

Also think about history. For each branch whose history you want preserved, block force pushes in GitHub. Like the rest of the branch rules, put these in place before you turn PR Steward on.